**Q: Practice setting options in the corporate-legal cold-start interview?**

There are five. The cold-start interview, the setup skill of the corporate-legal plugin in Anthropic's anthropics/claude-for-legal repository, presents these choices when it asks where you practice:

1. Solo / small firm (no hierarchy)
2. Midsize / large firm
3. In-house
4. Government / legal aid / clinic
5. "My practice doesn't fit any of these"

The first four lead to escalation questions suited to that setting. The fifth exists for anyone whose work falls outside those categories, and the interview's prompt for it reads "say so. I'll adapt."